**Does the PubMed Connector Cover Your Task? A Decision Guide**

Someone deciding whether to add the PubMed connector to Claude can work through the questions below. The connector lets Claude search biomedical literature from PubMed, and it is listed in the Claude marketplace at claude.com/marketplace/plugins/pubmed-connector.

**Is the literature biomedical?** That is the field the connector serves. It opens PubMed's biomedical citations to Claude, along with the archive of full-text articles held by PubMed Central (PMC).

**Do you need to find papers?** Searching for articles and finding related research are both stated capabilities. The tool list includes `search_articles` and `find_related_articles`, as well as `lookup_article_by_citation`.

**Are an abstract and metadata enough?** Retrieval of metadata and abstracts is part of what the connector offers, and `get_article_metadata` is among its tools.

**Do you need the whole article?** The answer depends on where the article is held. The connector can access full-text content "when available in PMC." If a paper is in PubMed Central, its full text is within the connector's stated reach, and the tool list includes `get_full_text_article`. If the paper is not in PMC, the connector does not offer its full text.

**Does the task involve article IDs or copyright?** Two further tools carry names that refer to these subjects: `convert_article_ids` and `get_copyright_status`.

Counting every tool named above gives the PubMed connector's complete set of seven: `search_articles`, `find_related_articles`, `lookup_article_by_citation`, `get_article_metadata`, `get_full_text_article`, `convert_article_ids` and `get_copyright_status`.